**I just signed up for Claude and I'm a bit lost. Is there one place in the official help site for the basics, like chatting, projects, and working with files?**

Yes. Go to the Claude Help Center at support.claude.com and open the collection named "Claude". A collection is a group of related help articles, and this one covers getting started with Claude across everyday conversations, projects, and files. Its address is https://support.claude.com/en/collections/4078531-claude.

The Claude collection is divided into smaller collections: Get started with Claude, Account management, Conversation management, Features and capabilities, Personalization and settings, Troubleshooting, and Usage and limits. Since you have only just signed up, Get started with Claude is the natural first stop.